Step 6, moving traffic, is the last of six steps on the Claude Platform path where a vendor's customers (end customers) apply to Anthropic for zero data retention (ZDR), and no end customer's traffic moves before it. Step 1, separating traffic, and step 2, accepting the Platform Zero Data Retention terms, happen once; after accepting, the vendor checks that access is on. Steps 3–6 repeat for every end customer, beginning with the user profile and then the enrollment link.